# Decision guide: adding a repository for PR Steward without surprise billing

Repositories are added for PR Steward, Claude's feature that pushes fixes to GitHub pull requests, at **Organization settings > Claude Ship** (claude.ai/admin-settings/claude-ship). You click **Add**, connect a GitHub account if asked, and select the repository. It then shows up in the **Repositories** table with its **Steward** setting. The same action can start Code Review on the repository, and Code Review is billed. What happens depends on whether the table was empty.

**Is the table empty?** A dialog asks what Claude does on the repositories that you add.

| Choice in the dialog | Result |
| :- | :- |
| **Code review** | This is selected by default, and Code Review is billed. |
| **Steward** | PR Steward turns on for the organization and for those repositories before you have set a spend limit. |
| **Not now** | The repository stays listed. This is the choice to make during PR Steward setup. |

**Does the table already have entries?** No dialog opens. The new repository is set up by default for review at every push.

**Do you want less review than that, or none?** Set when reviews run for the repository, or turn off Code Review for it.

**Why avoid Steward in the dialog?** PR Steward has no spend limit of its own until a monthly one is set at **Organization settings > Usage**, under **Services**, in the **PR Steward** row. The usual order is to click the **Steward** switch and **Turn on** for the organization, set that limit, and only then enable the repository. Someone with only the Claude Ship Admin permission asks an Owner to set the limit.